Work that runs for hours or days is within what Anthropic says its coding product can handle. The product in question is Claude Code, and Anthropic's page describes it as producing the plan for a task itself and putting clarifying questions to the user. A multi-day migration is one example that Anthropic gives of a long job that a user can hand over to Claude Code.